Leila tests software for a small consultancy. While she clicks through a Zoom Team Chat app's web page, one request never completes, and the browser shows `ERR_BLOCKED_BY_CLIENT`. She starts drafting a bug report saying that the server is down.

The report would be premature. According to the Team Chat troubleshooting guide in the partner-built Zoom plugin for Claude (anthropics/knowledge-work-plugins), this error means that a browser extension, ad blocker or privacy filter blocked the request.

The guide advises two checks. Leila should test again in Incognito, or with extensions disabled for the app's host. She should also confirm the backend route with `curl`, the command-line HTTP client, before treating the error as a server failure. If `curl` gets a proper answer from the route, the evidence points to her browser setup.